# How Claude Code combines managed settings from several sources

An organization can give Claude Code policy in two ways. Server-managed settings, available on Claude for Teams and Claude for Enterprise, come from Anthropic's servers. Endpoint-managed settings are placed on the device through MDM, registry policy or a `managed-settings.json` file. Server-managed settings rank higher. By default, Claude Code picks one managed source by rank, called the selected source, and reads most keys from it alone.

Some keys follow their own rules. The exceptions include:

- Cross-source lock keys, a small set that includes the sandbox allowlist locks
- The `env` block
- `allowedProviders`, where a list set on the machine combines with a server-managed list (v2.1.285 or later)
- Login keys, such as `forceLoginOrgUUID` and `forceLoginGatewayUrl`
- `customHeadersHelper`, `enforceAnthropicSignIn` and `allowedAdminConsoleOrgUUIDs`

The `env` block needs the closest reading. From Claude Code v2.1.223, it merges variable by variable across the admin-controlled sources. An endpoint-managed entry takes effect when the server-managed configuration doesn't set that variable, and also while a cached server value for it is being withheld until the server confirms it.

Two groups of variables stay out of this merge. The first is the telemetry unit: the `OTEL_EXPORTER_OTLP_*` exporter keys, the `OTEL_LOG_*` content-capture toggles, `OTEL_LOGS_EXPORTER`, and the beta tracing variables `ENABLE_BETA_TRACING_DETAILED` and `BETA_TRACING_ENDPOINT`. They travel together and come from the highest source that sets any one of them, so one source's exporter endpoint never meets another source's credentials.

Credential-paired routing is the second group. Keys such as `apiKeyHelper` and `otelHeadersHelper` are read only from the selected source. When a source sets routing variables alongside such a key, those routing variables count only if that source is the selected one.